A deploy that must follow a passing test run needs a gate in your application's code, which refuses to deploy until the check has really passed. The same goes for a payment that awaits approval. Claude's interpretation of a tool result isn't a safeguard to depend on. The reason is that once a call is answered with `status: "running"`, Claude is free to call other tools before the outcome arrives, which is how async tools on the Claude Messages API work.